**Q: I put `allowedProviders` in our server-managed settings for Claude Code as part of our HIPAA prep. That blocks cloud providers and gateways everywhere, right?**

No. If `allowedProviders` is set only in server-managed settings, a developer can still start Claude Code on a cloud provider or a gateway. To block those sessions, the key also has to be in endpoint-managed settings, meaning the managed settings that you deploy to developers' computers:

```json
{
  "allowedProviders": ["anthropic"]
}
```

Once the key is set there, Claude Code v2.1.285 or later refuses to start on a cloud provider or a gateway. The version matters, because releases older than v2.1.285 ignore `allowedProviders` and can still start on those connections. That is also the minimum Claude Code version that the HIPAA configuration on Claude Enterprise plans requires.